**I'm drafting a decommissioning checklist. What's the full inventory of things Claude Tag deletes when a Slack channel is removed?**

Channel removal in Claude Tag deletes five groups of data:

- The channel's stored settings and its Bundle attachments. The Bundles themselves and their contents survive.
- Configuration that the API doesn't show, such as the channel's own lists of plugins, skills, and channel managers.
- Its sessions and their transcripts, including sessions that are still running.
- Its memory, meaning what Claude keeps about the channel between sessions.
- Its routines (scheduled tasks) and the artifacts published from the channel.

Some data can still remain afterward, such as workspace notes that Claude saved from the channel. Removal is irreversible. The Claude Tag API that performs it is in beta and available only to Claude Enterprise organizations.